The query of a URL-style database connection string is the part after the `?`. For self-hosted Claude Managed Agents, it must not give a user, password, host, port or database that differs from the rest of the URL. The server starts only if this holds, whichever release you upgrade from. Where the two disagree, keep the value in the query and delete the one elsewhere in the URL.